An app that wants to greet users by name after Sign in with Claude (Claude Platform, beta) has to request it, and the scope for that is `profile`. It is added to the `scope` value next to the ones for identity and email address. Those two show up on Claude's approval page as **Confirm your identity** and **Share your email address**, and are requested with `openid email`. With these scopes, the user is not asked for an organization while approving the app.